Hard stops such as spend limits cap losses without making any task cheaper. Per-task savings come from a control the model can see and pace its work against, and on the Claude API that control is the task budget. Do not treat it as an enforced ceiling, because it guides the model without stopping it; test whether spend on your workload stays within it. The feature is beta, requires streaming, and not every current model supports it.